**Where does the ip-legal takedown skill save a DMCA notice, and do I get to see it first?**

You see it before anything is written. In send mode (`/ip-legal:takedown --send`), the takedown skill in Anthropic's claude-for-legal ip-legal plugin tells Claude to show the DMCA notice as plain text in the chat and to iterate with you before committing it to disk. The file then goes to:

```
<matter-folder>/takedown/<slug>/notice-v<N>.md
```

A .docx can be produced instead if the service provider accepts that format, but the skill notes that most providers accept pasted text or a web-form submission. The saved content is meant to be ready to paste into the provider's DMCA intake form or to send to its designated agent.